**Claude GitHub App repository access and organization-wide Code Review**

The Claude GitHub App's repository access determines how far organization-wide Claude Code Review reaches. When the app was installed on selected repositories rather than all of them, setting **Review runs** on the GitHub organization's row makes Claude review those selected repositories. Covering the organization doesn't extend the app to the others. To bring in the rest, change the app's repository access on GitHub.